Priya, a backend engineer, has spent an afternoon stitching together blog snippets to get an AI agent running, and none of them fit together. She wants two things: whole projects she can run, and step-by-step lessons in Python.

For the Claude Agent SDK, these live in two separate places. Complete, runnable example applications are kept in the `claude-agent-sdk-demos` repository on GitHub:

```
https://github.com/anthropics/claude-agent-sdk-demos
```

Guided recipes in Python are kept in the Claude Cookbook. Priya should open the GitHub repository when she wants a finished Agent SDK application to run and read, and turn to the Claude Cookbook when she wants to be walked through a technique in Python.